Voice mode on a mobile device lets a Claude user rehearse a presentation out loud. The spoken run-through is transcribed, and Claude gives feedback on it. A useful prompt announces that the findings will be presented as in the real talk and asks Claude whether the explanation is clear, whether important nuances are missing and whether different aspects deserve emphasis. The practice catches unclear explanations before the actual presentation.